Running the MCP tunnel stack on a cluster rather than on one machine calls for a different installer. Docker Compose covers the single-host case. For a Kubernetes cluster, the software that connects your private MCP servers to a Claude Platform tunnel is installed with the Anthropic Helm chart. Because MCP tunnels are still in research preview, trying them depends on an access request through `https://claude.com/form/mcp-tunnels`.